Where inference runs, where conversations are kept, and what Anthropic receives all have stated answers for one kind of deployment. The customer's own cloud handles inference, in regions the customer picks, and conversation history is kept locally. Two further things are under the customer's control: the endpoints reached by data connectors and the aggregated telemetry sent to Anthropic. Anthropic described this arrangement on June 22, 2026 for Claude Desktop on AWS, Google Cloud, and Microsoft Foundry.